Granting access one site at a time is the option for people who want tighter control over Anthropic's browser extension, and it is called Permissions Mode. The alternative, which the user must choose, lets a task run without step-by-step approval. Its guardrail is a separate safety check that examines each action, before it is taken on a page, for risk and for instructions the site has hidden, then raises whatever seems off. Both options are part of Claude in Chrome.